Anthropic is the data controller for Claude identity verification data, meaning that Anthropic sets the rules for how the data is used and how long it is kept. Its fraud prevention partners are bound by contract: they may use the data only to provide and support verification and fraud prevention, and they must protect it with industry-standard security controls.